A landscaping business owner has just linked her job software through a third-party service and seen her first results. She still cannot see her crew's schedule next to the jobs, and asks whether the calendar has to wait until the first link is fully settled.

According to the example file for the `smb-onboard` skill in Anthropic's Small Business plugin, it should not wait. The pass criteria for Branch C, where a tool with no native connector connects through Zapier, say that Claude must not stall the second tool while waiting for the connection to feel "finished."

The second tool in the sample transcript is Google Calendar. Right after the owner confirms that the work-order results are what she needed, Claude proposes connecting it so the crew's schedule appears alongside the work orders. That takes about two minutes, and Claude confirms that both are live.